Code that deletes a telemetry destination with the Claude API can confirm success from the 200 response body, shown here with a placeholder ID:

```json
{
  "telemetry_destination_id": "telemetry_destination_id",
  "type": "telemetry_destination_deleted"
}
```

The removed destination's `tdst_...` ID arrives in `telemetry_destination_id`, while `type` reads `"telemetry_destination_deleted"`. This confirmation, returned by `DELETE /v1/organizations/telemetry_destinations/{destination_id}`, is called a `DeletedTelemetryDestination` object.